**Reference: markers and labels tied to commercial-legal setup**

The cold-start-interview skill of the commercial-legal plugin (anthropics/claude-for-legal) specifies several fixed strings. Some go in the configuration file `~/.claude/plugins/config/claude-for-legal/commercial-legal/CLAUDE.md`, and others appear in conversation or on outputs.

**`<!-- SETUP PAUSED AT: [section name] — run /commercial-legal:cold-start-interview to resume -->`**
This comment heads a partial configuration. Claude is told to write it when the user says "pause", "stop" or "let me come back to this". A later run of `/commercial-legal:cold-start-interview` that finds a paused file should state the section reached, confirm the saved answers, and offer a choice between resuming and starting over, with no answered question asked twice.

**`[PENDING]`**
The marker for fields still unanswered in a paused configuration. The skill keeps it distinct from `[PLACEHOLDER]`.

**`[premise flagged — verify]`**
A tag used during the interview when a legal fact stated by the user conflicts with Claude's understanding or with pasted material, accompanied by a request to confirm. The check covers rule citations, statute numbers, case names, deadlines, thresholds, jurisdictions and registration numbers, applies where the fact can be checked, and happens before anything is written. It exists because an error in CLAUDE.md would carry into every future output.

**"PRIVILEGED & CONFIDENTIAL — ATTORNEY WORK PRODUCT"**
The work-product header for users who chose the lawyer role in the interview. It appears on every /review, /amendment-history and /renewal-tracker output.

**"RESEARCH NOTES — NOT LEGAL ADVICE"**
The header on those same outputs for users who chose a non-lawyer role. Their outputs are also framed as research.